**Submitting several Claude requests as one batch from C#**

*Need to submit many prompts as a single batch job. C#. What's the call?*

Use `client.Messages.Batches.Create` from the Anthropic C# SDK, the entry point for creating a batch with the Message Batches API. It takes a `BatchCreateParams` object whose `Requests` property holds the individual requests that make up the batch.

```csharp
var batch = await client.Messages.Batches.Create(new BatchCreateParams
{
    Requests =
    [
        new()
        {
            CustomID = "req-1",
            Params = new()
            {
                Model = "claude-opus-5-6",
                MaxTokens = 1024,
                Messages = [new UserMessageParam { Content = "Hello" }],
            },
        },
    ],
});
```

Here `client` is an `AnthropicClient`. Add one entry to `Requests` per prompt. The awaited result is the batch object, and its `ID` is what you pass to `Retrieve` and `ResultsStreaming` afterward.